**My understanding is that the Claude Enterprise Admin API lets me manage groups, but for custom roles it only offers reading. Have I got that right?**

That matches what Anthropic announced in the Claude changelog on July 14, 2026. For groups, the Admin API beta lets a Claude Enterprise organization manage the groups themselves and also who belongs to each one. For custom roles, reading is the only operation that the announcement lists. Both kinds of request need the `anthropic-beta: ce-user-management-2026-07-13` header.